**I maintain an inventory of the tools our integrations expose. What exactly does the Replit plugin in the Claude marketplace list?**

The Replit plugin's page in the Claude marketplace lists five tools:

- `create_app_from_prompt`
- `resolve_app_by_name`
- `update_app_using_prompt`
- `ask_question`
- `import-claude-design-from-url`

Copy the names carefully, because the first four use underscores while `import-claude-design-from-url` uses hyphens. The tools belong to Replit's MCP server, which the listing describes as powered by Replit Agent. The listing says that the server lets users create, update, and manage full-stack web and mobile applications from Claude using natural language, and ask the Agent questions about their project.